**`~/.local/share/claude/ClaudeCode.app` and restarted sessions (Claude Code v2.1.295)**

`~/.local/share/claude/ClaudeCode.app` is the folder that background session host processes run from on macOS with the native installer when sessions restart together after an update. Claude Code v2.1.295 made those processes use this same folder. Previously they could run from the `claude` binary's own path instead. macOS can list that path as a separate entry, so the prompts for access to protected folders such as Desktop, Documents, or Downloads could come back after an update. Background sessions are managed in agent view, a research-preview feature.